A bakery franchise's developer has two command variants in old notes for reconfiguring the containers that connect Claude to the recipe-costing tool, and can't remember which one applies.

For a Claude Enterprise MCP tunnel on Docker Compose, both run from the deployment directory on the first host only. If setup needs no token, as with your own certificate authority (CA), use:

```bash
docker compose run --rm -T setup
```

Otherwise, or if you got a new setup token, use this and paste the token at the prompt:

```bash
(
  printf 'Setup token: '; read -rs API_TOKEN; echo
  export API_TOKEN
  docker compose run --rm -T -e API_TOKEN setup </dev/null
)
```

Setup writes its CA and the proxy's server certificate to `data/` and keeps a CA that it finds there, so don't remove that directory. A passing run's log ends with `init completed successfully`. Research preview tunnels require release 3.0.0 or later.